Li Wen has written separate glue code for each internal system that her Claude application on Amazon Bedrock talks to. A colleague mentioned that an open standard exists for this, and she wants lessons that cover both the server side and the client side.

The standard is the Model Context Protocol (MCP), and the Claude Academy course Claude with Amazon Bedrock gives it a full section. Introducing MCP comes first, followed by MCP clients and project setup. She then reaches defining tools with MCP, the server inspector and implementing a client. Resources get two lessons, Defining resources and Accessing resources, and prompts get two more, Defining prompts and Prompts in the client. An MCP review and a quiz on Model Context Protocol close the section.